If the run of a Claude Code cloud scheduled task is missing from the session results of Anthropic's Compliance API, that is the usual outcome. Every such run counts as a Claude Code cloud session, a category that both session endpoint families, local and remote, leave out. Project membership changes this: a cloud session or task run belonging to a project in the new projects experience (beta coverage) can be returned. The filter to look at for those cases is `project_ids[]`.